**I assumed I'd put a firewall allowlist on the self-hosted Agent Proxy's outbound traffic. Is that the right design?**

The recommended design restricts the inbound side. Allow connections to the proxy's listener, or to the TLS terminator in front of it, only from your runners, and block every other client.

Leave outbound open on Claude Code's self-hosted Agent Proxy (beta). Your Claude Tag bundles, which hold entries that allow or block domains, decide which hosts sessions reach beyond the Anthropic hosts that are allowed by default. One qualification applies: the proxy does connect to private address ranges, so block new connections to ranges that sessions don't need, such as admin and production networks.